An analyst is handed a finding on a server that nobody claims. To learn who owns it, how dangerous the issue is and which fix procedure applies, he would normally search half a dozen systems.

Cogent's platform, described in the Cogent case study on claude.com, handles this investigation with Claude as the reasoning layer. It pulls continuously from scanners, logs, asset inventories and threat feeds to build environmental context, which does not exist ready-made anywhere in a customer's environment. Its investigative agent then works autonomously on three jobs: tracing asset ownership across systems, combining threat intelligence and business context into a risk score, and mapping the remediation processes that apply to each asset. When an issue needs deeper analysis, the security team can ask questions in plain language and receive clear, explainable findings.